**A refused custom tool call needs no result from the client**

Sometimes the right response to a custom tool call in Claude Managed Agents is to leave the tool unexecuted and send no result. In that case the server has already taken responsibility for finishing the call, supplying an error result on its own, and the agent keeps going. A `user.custom_tool_result` submitted for that call's id changes nothing. This is the behavior when the tool's `permission_policy` evaluates to deny, as shown on the `agent.custom_tool_use` event. Custom tools are defined via the beta `POST /v1/agents` endpoint, using `anthropic-beta: managed-agents-2026-04-01`.